Undoing a single attachment between a Slack channel or workspace and a named set of access means deleting its Bundle target. With the Claude Tag API (beta, Claude Enterprise organizations only) and an Enterprise Admin API key that has `write:claude_tag`, Python SDK code calls `bundles.targets.delete` with the target's ID and the Bundle's ID:

```python
client = anthropic.Anthropic()

target_id = "btgt_011CZkZpBv9yQd6wKhAr8MnU1CZkZwPd5fSj8tMxUr3ZcH"

deleted_target = client.beta.organization.claude_tag.bundles.targets.delete(
    target_id,
    bundle_id="capp_011CZkZjLP1cWxj5EtMmdgbq",
)

print(deleted_target.bundle_target_id)
```

The printed value comes from a `bundle_target_deleted` response. It vouches only for this target; the Bundle's attachments elsewhere, including one on the channel's workspace, continue to supply access.